A support operations lead, Tomás, reads the standing guidance that applies to Claude in his team's Slack workspace and finds text he does not remember writing. He needs to see which layers of configuration added to it.

In the Anthropic Terraform provider (public beta), the `anthropic_beta_claude_tag_slack_workspaces` data source exposes `items.sources.instructions`. It is a list because several settings levels can contribute text to `instructions`. The levels appear broadest first, in the order their text is joined, and the list is empty when no level contributes.

Each element has the same six read-only nested attributes as `items.sources.guest_policy`, the object that names where the guest policy comes from: `default`, `slack_channel`, `slack_default`, `slack_grid_channel`, `slack_parent_channel` and `slack_workspace`.

```hcl
data "anthropic_beta_claude_tag_slack_workspaces" "support" {
  slack_workspace_id = "T0123ABCD"
  include_inherited  = true
}

output "instruction_levels" {
  value = data.anthropic_beta_claude_tag_slack_workspaces.support.items[0].sources.instructions
}
```